**Field removal rules for `ant apply`**

`ant apply` (`ant` CLI 1.30.0 or later) keeps Claude API resources in sync with files in your repository, and it handles a field missing from a file in one of three ways:

- The field was in the file, you deleted it, and the API lets it be cleared: it's cleared on the resource.
- The field was deleted, but the API can't clear it: the current value stays.
- The field was never set in the file: the current value stays.